"Claude's auth token" and "Allowed websites" are the two fields to fill in on the Claude Tag connect form for Sentry. The first takes the API key from Sentry. The second comes preset to `sentry.io`. One exception applies: if your Sentry is self-hosted, use your own hostname in place of `sentry.io`. The form appears after you click Add and select Sentry under Claude's connectors.